Logs from Wen's research platform show that every short-lived helper agent asks every connected Model Context Protocol (MCP) server what tools it offers, although the answers rarely differ. She would like to fetch once and reuse, but worries that a server might answer differently for each connection.

SEP-2567 (Final, created 2026-03-11) removes that concern. With sessions gone, the results of `tools/list`, `resources/list` and `prompts/list` are session-independent: they have no per-session or per-connection scope to depend on. Her orchestrator can fetch each list once and let every subagent reuse the cached result.

The lists are not frozen, however. They can still change for other reasons, such as a server deployment or an auth change. Caching and invalidation for those cases are specified separately in SEP-2549, which defines a server-advertised TTL plus `notifications/*/list_changed`. Wen's cache has to follow those signals to avoid serving stale lists.